**`ANTHROPIC_BASE_URL`, `ANTHROPIC_API_KEY`, and `ANTHROPIC_AUTH_TOKEN` under Compose**

Docker Compose forwards these three variables from your terminal to the self-hosted Claude Managed Agents server, which then uses them for model calls. Clear them before the Compose commands that replace the server API key:

```bash
unset ANTHROPIC_BASE_URL ANTHROPIC_API_KEY ANTHROPIC_AUTH_TOKEN
export COMPOSE_FILE=docker-compose.yml:docker-compose.egress.yml
```

The second line is an example for stacks with extra Compose files. Name every file there, including `docker-compose.yml` and any `docker-compose.override.yml`. A stack with a custom project name also needs that name exported as `COMPOSE_PROJECT_NAME`.